**Structured outputs as the schema guarantee**

Structured outputs is the Claude feature that delivers guaranteed, schema-validated JSON. The response follows the schema that the developer supplies, and an `enum` in that schema limits a value to fixed options, apart from capitalization on Claude 5.5 and earlier models. One combination fails in the Messages API: on Claude 4.5 and earlier models, a request that sets `output_config.format` and also includes a prefill, meaning a final `assistant` message for Claude to continue, returns a 400 error.